Narration scripts for science documentaries run long, and the studio generating them with the Claude API is about to enable Resumable Messages. Its handler for declined requests currently logs the half-written passage and looks for a credit token. The developer asks which assumptions will break.

Both will. A refusal is a response that a safety classifier ended, shown by `stop_reason` set to `refusal`. With Resumable Messages turned on, it differs in two ways.

First, the interrupted block is left out of `content`, so the half-written passage is no longer there to log.

Second, the refusal can return a token to resume on another model. This token takes the place of the fallback credit token, which a hand-written retry otherwise redeems to avoid paying for a second cache write.

Since a refusal can return the resume token rather than always returning it, the handler also needs a path for when it is absent.